Server-side request forgery (SSRF) is a risk of OAuth Client ID Metadata Documents because the authorization server takes a URL from an unknown client and fetches it. SEP-991, the Model Context Protocol proposal created on 2025-07-07, lists four protections: validate URLs, limit the response size, time out requests, and rate limit outbound requests. These measures apply to the fetch that an MCP authorization server makes when it receives a client ID in the form of an HTTPS URL.